Unable to reach an MCP server that sits on a non-private address, a developer at a sailing-charter booking site pasted in two fixes at once: a list of permitted addresses and a switch that turns address checks off.

Only one of them can stay. The MCP tunnel proxy, part of MCP tunnels on Claude Platform (research preview), limits which addresses it connects to. By default, `upstream.allowed_ips` covers the RFC1918 private ranges, which explains the original failure. The field takes IPv4 CIDR ranges or single addresses. `upstream.disable_ip_validation`, `false` by default, removes upstream IP validation entirely when set to `true`. The two fields are mutually exclusive.

Since she knows the server's address, she keeps validation on and names it in `upstream.allowed_ips`, for example `203.0.113.10`, along with any other ranges her upstream MCP servers use. She deletes the `disable_ip_validation` line.